**Turning a text-only call into a vision call**

*Hi! I have text prompts working in the Anthropic Python SDK. Is there a special vision client or method I need to learn for pictures?*

No, you keep `anthropic.Anthropic()` and `client.messages.create`. The user message's `content` is a list of blocks, with the image block first and the text block second:

```python
import anthropic

client = anthropic.Anthropic()
message = client.messages.create(
    model="claude-opus-5-6",
    max_tokens=1024,
    messages=[
        {
            "role": "user",
            "content": [
                {
                    "type": "image",
                    "source": {
                        "type": "url",
                        "url": "https://platform.claude.com/docs/images/vision-example.jpg",
                    },
                },
                {"type": "text", "text": "Describe this image."},
            ],
        }
    ],
)
print(message)
```

To send a base64 image or a Files API upload instead, change only the `source` object. Amazon Bedrock and Claude Models on Google Cloud (Google managed) accept just the base64 variant.